Sometimes the entire work of connecting a business tool consists of walking the owner through a connection that already exists. That is the case when the product turns up among Claude's native connectors or in the MCP Registry, a listing of MCP servers in the open ecosystem. Claude then has no reason to search Zapier, since that step is reserved for products with no match. Anthropic's Small Business plugin describes this as the best outcome in the discovery file of its build-connector skill.